**The tokenizer question by starting model**

The tokenizer converts text into the tokens that are counted and limited. Claude Sonnet 5.6 has the same one as Claude Sonnet 5.5, Claude Sonnet 5 and Claude Haiku 5.5. Compared with Claude Sonnet 4.6, Claude Sonnet 4.5, Claude Sonnet 4 or Claude Haiku 4.5, identical text comes out about 30 percent higher, varying with content, which calls for another look at `max_tokens` and cost estimates. Whatever the starting point, compare usage on a few complete requests: the API can add a different number of tokens for the system prompt and tools.